A mobile developer is interrupted in two ways during a long afternoon: Claude Code keeps asking her to approve shell commands, and long notes from another session fill her screen. Claude Code 2.1.247 touched both.

Bash permission prompts gained a tip pointing to auto mode, with a one-keystroke option labeled "Yes, and switch to auto mode". Choosing it answers the prompt and moves her to auto mode in the same keystroke.

Cross-session peer messages, the ones another session sends to hers, now collapse by default to a single preview line:

```
Message from @<sender>: <first line>
```

She sees who wrote and how the message begins. When she wants the rest, Ctrl+O expands the full body.